# How to Point the Long-Horizon Coding Agent Demo at Your Own App

Anthropic's Long-Horizon Coding Agent Demo (GitHub: `anthropics/riv2025-long-horizon-coding-agent-demo`) builds full-stack applications from GitHub issues with AWS Bedrock AgentCore and the Claude Agent SDK. It was made for AWS re:Invent 2025 and is now archived and unmaintained. Its default project is an app called Canopy; these steps set up a different one, using `myapp` as a placeholder name.

**Step 1: Create a directory.** Add `prompts/myapp/`. Only `BUILD_PLAN.md`, the full project specification, is required. You may also add `EXAMPLE_TEST.txt`, an example test for the agent to follow, and `DEBUGGING_GUIDE.md`, with debugging tips specific to the project.

**Step 2: Write the plan.** The README ranks `BUILD_PLAN.md` as the most important file, since it tells the agent exactly what to build. Cover six areas:

- project overview: what the app does and who it is for
- technology stack: framework, build tools, styling, backend
- API specification: endpoints and request/response schemas
- data models: entities, relationships, database design
- UI specification: pages, components, layout
- test requirements: which tests to write and how to run them

`prompts/canopy/BUILD_PLAN.md` is a complete example to study first.

**Step 3: Launch with the name.**

```bash
make launch PROJECT_NAME=myapp

make launch-local PROJECT_NAME=myapp
```

**What gets loaded.** With `PROJECT_NAME=myapp`, the system reads `prompts/myapp/BUILD_PLAN.md` as the build plan, `prompts/myapp/EXAMPLE_TEST.txt` as test guidance and `prompts/myapp/DEBUGGING_GUIDE.md` for debugging context. Two shared files, `prompts/system_prompt.txt` and `prompts/DEBUGGING_GUIDE.md`, are loaded whatever name you pass.